Build engineer Sofia added a Claude Code install step to a container build. The step passed, and the next one failed with `command not found: claude`. A teammate hit the same message after installing inside WSL.

The Claude Code installer doesn't update PATH, the directories a shell searches for programs, in every setup. It leaves PATH unchanged when it runs inside WSL, and in CI, meaning the `CI` environment variable is `true` or `1`. The same holds when there is no terminal because the installer's output was redirected, as with `> install.log` or in a container build. It also leaves PATH alone when a different `claude` is still in PATH after the installer runs, which calls for checking conflicting installations.

Sofia and her teammate each add the install directory, `~/.local/bin` on Linux, to PATH themselves, then confirm with `claude --version`.